**Evaluation dataset of the Claude Cookbook contextual retrieval guide**

The Claude Cookbook guide "Enhancing RAG with contextual retrieval" (September 13, 2024) uses 9 codebases as its knowledge base, all pre-chunked with a basic character splitting mechanism. Its evaluation set holds 248 queries, each with a "golden chunk." Performance is scored with Pass@k, which checks whether the golden item is among the first k documents retrieved. On this dataset, Contextual Embeddings (adding context to each chunk before embedding) improved Pass@10 from about 87% to about 95%.